The earnings-analysis skill in Anthropic's financial-services repository marks three documents as "Primary Materials (REQUIRED)" for an earnings update. The first is the company's earnings press release. The second is its SEC filing, either a 10-Q (the quarterly report) or a 10-K (the annual report). The third is the transcript of the earnings call. Claude is told to collect all three for the latest quarter, after searching for that quarter and confirming it. The skill is part of the earnings-reviewer plugin.